**I went to look at my own usage in the Claude for Government portal and now the admin screens are gone. Do I have to sign out and back in to get them again?**

No, there is a link for that. In the Claude for Government Account portal, the area that shows your own details, the footer at the bottom of the page includes **Switch to admin view**. Selecting it takes you back to the administrative area. The link appears for organization owners and tenant administrators. A regular user with no administrative role sees only the Account portal, and the footer gives that user their email address and a **Sign out** button.